**Q: I suspect the reason a shop's website says "in stock" when the shelf is empty can be that stock counts only refresh overnight. Am I on the right track?**

You are, going by Anthropic's Code Modernization Playbook. It says many retailers still operate inventory systems developed decades ago. When point-of-sale systems update inventory only through nightly batch processes, it becomes problematic to provide the real-time inventory visibility that could save customers unnecessary trips for out-of-stock items. Services like buy-online-pickup-in-store become problematic for the same reason.

The playbook adds that Amazon and other digital-native retailers have shaped customer expectations around real-time visibility and channel integration, and that legacy systems often struggle to meet those expectations.